Requests holding many images may fail well before the Claude API's ceiling of 600. One cause is total payload: the first-party API accepts 128 MB per request, and other platforms apply different caps. To shrink the payload, upload the images once and cite the returned `file_id` values, which is what the Files API provides. File references do not fully remove the risk with many large images, so make them smaller in pixels or bytes before uploading.